`VIDEO_SDK_TOKEN` / `VIDEO_SDK_JWT` appear under the heading "Runtime-only values" in the Video SDK environment variable reference of the Zoom plugin for Claude, part of Anthropic's knowledge-work-plugins repository. The reference lists them apart from its table of standard `.env` keys for Zoom Video SDK apps and describes them as short-lived and generated server-side.